# Troubleshooting: A Custom Agent Skill Upload to the Claude API Does Not Succeed

A custom Agent Skill is a set of instructions, scripts, and resources described by a `SKILL.md` file, and it is uploaded through the Skills API to become available in a workspace. When an upload does not go through, compare the bundle with each requirement below.

**Is the content 30 MB or more once unpacked?** The total must be under 30 MB, counted uncompressed. A 12 MB zip archive that expands to 40 MB breaks the limit even though the archive looks small.

**Does the frontmatter `name` follow the rules?** It may have at most 64 characters, drawn only from lowercase letters, numbers, and hyphens. XML tags are disallowed, and so are the reserved words `anthropic` and `claude`. The name `sales_report` fails on the underscore and `anthropic-sales` fails on the reserved word, while `sales-report` meets the rules.

**Is the frontmatter `description` valid?** Three conditions apply: it is non-empty, it is no longer than 1,024 characters, and it has no XML tags.

**Do the files carry the intended names?** The upload can be a zip archive or individual file objects, and files are identified by the file name attached to them. Inspect the `;filename=` suffix in a cURL request, or the file name arguments in an SDK call. `SKILL.md` has to end up at the upload root or at the top of a single enclosing folder.

To send an archive of a directory named `financial_skill/`, build it with:

```bash
zip -r financial_skill.zip financial_skill/
```